**Self-test: the earlier computer use tools**

These exercises cover computer use on Claude Platform, the tool that lets Claude operate a desktop. The current form is the computer toolset, `computer_toolset_20260801`; the earlier versions are `computer_20251124` and `computer_20250124`.

**1.** What does a request with the entry below still need, and where does the application find each action?

```json
{"type": "computer_20251124", "name": "computer", "display_width_px": 1024, "display_height_px": 768}
```

*Answer.* It needs the beta `computer-use-2025-11-24`, plus a model and platform that offer this tool, since it keeps working only there. The action is in `input.action`. The `name: "computer"` field and the two display fields belong to this form.

**2.** A team runs Claude Fable 5.2 on Claude Platform on AWS. May it send `computer_20251124`?

*Answer.* No. Claude Fable 5.2 rejects that tool everywhere except Amazon Bedrock. On Claude Platform on AWS it takes the toolset.

**3.** Does any platform let Claude Mythos 5.2 use `computer_20250124`?

*Answer.* None does. Claude Mythos 5.2 and Claude Fable 5.2 both reject it everywhere. Wherever computer use is offered, both models take the toolset.

**4.** A developer preparing a move to Claude Opus 5.5 wants to run the old agent loop and the new toolset loop against one model, in separate requests. Which model fits?

*Answer.* Claude Opus 5. It accepts the toolset and `computer_20251124` alike, so the request and agent-loop changes for Claude Opus 5.5 can be tested on it.